**`error.type` on Claude Code OpenTelemetry spans**

`error.type` is one of the additions that Claude Code 2.1.346 (December 11, 2026) made to its OpenTelemetry spans, together with request settings and tool names. The same release changed how failures are marked: failed turns were given the status error. Because of that change, the release note advised checking any dashboards and alerts that count the error status.